**Q: I'm new to building agents. Does Anthropic give finance teams any starting points, or do we have to design every workflow from scratch?**

Anthropic provides agent templates for financial services, so there are starting points. The templates cover four kinds of work: pitch books, credit memos, KYC (know your customer) screening, and fund accounting. They come in more than one form. Teams can use them as plugins in Claude and in Claude Code, Anthropic's coding agent that works in the terminal. They are also available as a cookbook for Claude Managed Agents. Anthropic describes this as flexible deployment, and says the templates let teams partner with Claude on real financial work.